**Reading a known URL versus searching the web with Claude**

When the address of a page or PDF is already known and its full content is needed, the server tool to give Claude is the web fetch tool. When current information has to be found first, the matching server tool is the web search tool. Claude can write and execute code that sifts what either tool returns before it enters the context window, a capability named dynamic filtering. Confining both tools to permitted sites, or keeping them off blocked ones, is done with web domain restrictions.